**Worked example: applying the Keswick Drives lesson from Deal Desk**

Deal Desk is a Claude Managed Agents sample app in Anthropic's `cwc-workshops` repository on GitHub. It models a multi-agent M&A research team whose coordinator agent reads prior-deal lessons from a memory store. Among those lessons is a seed entry on an invented company, Keswick Drives, kept at `production-ready-agent/seed/memories/keswick.md`. Its financial figures are fictional as well.

The entry is a brief record of a past deal, headed "Keswick Drives - PASSED (2025)", that gives the outcome, a "Why" and a "Lesson". The lesson states:

> customer concentration >30% with near-term renewal = automatic HOLD until renewal clears, regardless of multiple.

Customer concentration is the share of revenue that comes from one customer. Keswick's own figures can be checked against the rule step by step.

1. **Is concentration above 30%?** Keswick, a variable-frequency drive OEM (original equipment manufacturer) with $28M in revenue, drew 38% of that revenue from one automotive customer. The first condition is met.
2. **Is a contract renewal near?** That customer's contract was up for renewal in 11 months. The entry sets no numeric cutoff for "near-term", but this is the case that the lesson was drawn from. Management offered nothing on the probability of renewal beyond "we think it's fine."
3. **Does the valuation multiple matter?** It does not, because the HOLD applies regardless of the multiple.
4. **When does the HOLD end?** It lasts until the renewal clears.

The rule joins both conditions. A target with 38% concentration and no upcoming renewal falls outside its wording, and so does a target with a renewal due soon from a customer that supplies 25% of revenue.